A marketing technologist has collected instructions, two Python helpers, a logo, a slide template and some long notes for Claude, all loose in one shared folder. Nobody on her team can tell which file belongs to which job.

These pieces make up custom skills, packages of specialized expertise for Claude. The Claude Cookbook recommends one folder per skill, each containing SKILL.md, with the other parts added as needed:

```
custom_skills/
├── financial_analyzer/
│   ├── SKILL.md
│   ├── scripts/
│   └── tests/
├── brand_guidelines/
│   ├── SKILL.md
│   ├── REFERENCE.md
│   └── assets/
```

Modular Python or JS files go in `scripts/`, and unit tests for those scripts go in `tests/`. `REFERENCE.md` holds additional documentation, while `assets/` stores items such as logos and templates. In this layout the analyzer has no assets and the brand skill has no scripts, so each folder carries only what it uses.